A marketing operations specialist keeps adjusting the prompt of an agent that builds slide decks. Some decks look better afterward and some look worse, and she cannot tell whether a given edit helped.

"Eval-Driven Agent Development", a Code with Claude workshop in the `eval-driven-agent-development/` folder of anthropics/cwc-workshops, shows how to replace impressions with scores. It iterates a PPTX-generating Managed Agent through six variants in order: naive, visual, typography, palette, density and QA-loop.

Each variant is scored against a 10-task suite with a two-layer grader. One layer computes programmatic metrics from the `.pptx` XML. The other is LLM-as-judge, in which a language model assesses the rendered slides. The file's structure and the slides' appearance are therefore both graded, and the workshop's stated purpose is that every prompt change is "measured, not vibed."